Yuki wants to replace the key that signs events arriving at her receiver. Her plan was to cancel the registration, create another and accept a short gap.

The MCP Events Extension (SEP-3415, 2026-10-05) allows rotation in place. She refreshes the webhook subscription by calling `events/subscribe` with the same subscription key (principal, `delivery.url`, `name`, `arguments`) and a new `delivery.secret`, which replaces the old one:

```jsonc
"delivery": {
  "mode": "webhook",
  "url": "https://proxy.example.com/hooks/client123",
  "secret": "whsec_<base64-of-24-to-64-random-bytes>"
}
```

The client always supplies the secret, which MUST be `whsec_` followed by the base64 encoding of 24 to 64 random bytes. For a short grace window, the server SHOULD dual-sign with the old and new secrets using Standard Webhooks multi-signature, so in-flight deliveries verify under either.